**Keeping a 1920x1080 screenshot at full size**

A full-HD screenshot costs 69 × 39 = 2691 visual tokens in the Claude API, the unit in which image cost is counted. To pass through without being downscaled, it needs a model whose limits cover both that count and the 1920 px width. Ceilings of 4784 visual tokens and 2576 px on the long edge do so, and they belong to the high-resolution tier, used by Claude 4.7 and later models. Any other Claude model has lower limits and would resize this screenshot.